**Q: Which parameter limits how long a compaction summary can be? I've been hunting for one.**

It's the one you already send: `max_tokens`. With threshold compaction on the Claude API (beta, header `compact-2026-01-12`), the API writes a summary of older context partway through an ordinary request once input tokens reach your trigger. That request's `max_tokens` caps the summary too.

So size `max_tokens` with a long summary in mind, not just the typical answer. Anthropic's Python examples set it to 16000:

```python
response = client.beta.messages.create(
    betas=["compact-2026-01-12"],
    model="claude-opus-5-6",
    max_tokens=16000,  # caps the summary as well
    messages=messages,
    context_management={"edits": [{"type": "compact_20260112"}]},
)
```

A small value picked for brief replies would place that same small limit on the summary.